**What exactly is Lindy? I saw it listed among Anthropic's customers.**

Lindy is an AI-powered automation platform. Businesses use it to create AI agents, meaning software workers driven by a language model, that operate alongside human teams. The agents take over repetitive tasks so that employees can spend their time on strategic, creative work. Anthropic features Lindy as a Claude Platform customer in a case study titled "Lindy empowers teams to scale with AI Agents powered by Claude," and Claude is the default model behind Lindy's agents.